After approving a new client of its logistics-planning tool, a support engineer sees a link appear in the Claude Console. He assumes that the client must click something to prove who they are, and he starts drafting an email.

That email is unnecessary. His company has already marked this client as eligible for Enterprise Frontier Safeguards (EFS). The mark is the platform's statement, on the client's user profile, that the client is eligible. For a customer whom the platform marked, Anthropic accepts the mark in place of its own verification.

On Claude Platform, this removes two tasks. The platform neither creates nor sends that customer a verification link for EFS. It also has no need for the Verification Portal link (https://portal.anthropic.com), which the Claude Console might display when someone adds or marks a user profile.